**Q: Where does Claude pull information from for an On-Call Kit handoff, and over what period?**

The `handoff` skill in Anthropic's On-Call Kit has Claude fan out across every capability in `STACK.md`, the generated file that maps each capability to the tool a channel has connected. The shift window defaults to the week since the last handoff. The sweep covers:

- `pager`: every page and incident, with state, severity and resolution
- `alert-channels`: what fired, what people said, what never got a thread
- `code`: merges/PRs touching on-call-relevant paths, reverts and deploys
- `metrics`: the week-over-week trend of the health signals in `ONCALL.md`

Two further inputs complete the list: every entry appended to `lessons.md` during the shift, and each incident record's history over the same window.